**Q: Our drawing went from one revision to the next after a lot was made. When the ncr-writeup skill writes up that lot, it cites the newest revision, right?**

No, it uses the revision the part was actually built to. The ncr-writeup skill in Anthropic's Claude for Manufacturing plugin writes the nonconformance report (NCR), the formal record that something did not meet its requirement. It tells Claude to locate the drawing, spec or clause that was violated and cite four things: the document, the locator inside that document, the characteristic, and the stated value. That citation is made at the as-built revision, not the current one, so for your lot the earlier drawing revision is the one that appears in the NCR.